Claude Code's shell sandbox and its own Web Fetch tool both take a host list from the desktop app when they run inside a Code session of Claude Desktop on third-party (3P). The hosts arrive in the form of managed settings, and they come from the egress allowlist key `allowedEgressHosts`. An administrator who also deploys Claude Code managed settings separately should check which set wins, because the allowlist applies only when those separate settings don't take precedence.